**Waiting for a Security posture mismatch to repeat**

Most mismatches between stored attestation events and current Security posture results need a second sighting before anyone acts, and that sighting must come on the next run that reads the organization. Unread runs leave the wait untouched. A failing check possibly displayed as Passed (row 6 of the decision table) gets immediate action, while missing activities (rows 10 and 11) are handled through the rules for placeholders, which stand in for what a source lacks. In the Compliance API's daily check, all of these carry the verdict Look into.